At a university with a Claude Enterprise organization, the research groups in Claude are provisioned by the campus identity provider. An administrator named Helen wants to slip a visiting scholar into one of them quickly with a script.

The Claude API will not do that for this kind of group. Add RBAC Group Member (`POST /v1/organizations/rbac_groups/{rbac_group_id}/members`) normally adds a User to an RBAC Group, but membership of groups provisioned by an identity provider cannot be modified via the API. Such groups have the source type `"scim"`. Since the research group is one of them, the endpoint cannot add the scholar to it.

Helen should therefore know the source type of a group before scripting additions, and leave every `"scim"` group out of the list. The RBAC Groups API itself is limited to Claude Enterprise organizations.